A freight-quoting service in Java forces a rate-lookup tool and a fixed output format on every call. Reusing those settings to ask Claude for a conversation summary gets the request rejected.

On-demand compaction (Claude API beta, header `compact-2026-09-04`) needs several parameters removed. `context_management` cannot share a request with it. `stop_sequences`, `output_config.format` and a `tool_choice` of type `any` or `tool` would do nothing on a summarization call, so the API rejects them.

| API name | Java, PHP | C#, Go |
|---|---|---|
| `context_management` | `contextManagement` | `ContextManagement` |
| `stop_sequences` | `stopSequences` | `StopSequences` |
| `output_config.format` | `outputConfig.format` | `OutputConfig.Format` |
| `tool_choice` | `toolChoice` | `ToolChoice` |

Ruby spells the format setting `output_config.format_`. The freight service strips these from the compaction request only. The tool definitions and system prompt stay, because they should match the rest of the conversation.